A lambda written as `input -> String.valueOf(input.a + input.b)` stops one step short as a Java tool for Claude. It turns the number into text, but the tool runner in the Claude API's Java SDK (beta; it runs tools automatically) expects a `BetaToolResultBlockParam.Content`. A JSON string from a captured application object, say `weatherService.currentWeather(input.location, input.unit)`, needs the same final step. The wrapper for text is `BetaToolResultBlockParam.Content.ofString()`.

```java
// CalculateSum is an input class with double fields a and b
BetaRunnableTool calculateSum = BetaRunnableTool.of(
    CalculateSum.class,
    input -> BetaToolResultBlockParam.Content.ofString(
        String.valueOf(input.a + input.b)));
```